**Memory and Dreaming in Claude Managed Agents**

Anthropic describes the memory system for self-improving agents in Claude Managed Agents as having two parts that act at different times. Memory operates during the work: it lets each agent capture what it learns as it goes. Dreaming operates between sessions: it refines that memory, pulls together learnings shared across agents, and keeps the memory up to date.

Dreaming is a scheduled process. When it runs, it looks over agent sessions and memory stores, extracts patterns, and curates memories, with the aim that agents get better over time. A developer may let it write its updates to memory automatically or may choose to review the changes before they land.

According to Anthropic, dreaming brings out patterns that a single agent can't see on its own. These include mistakes that recur, workflows that agents converge on, and preferences shared across a team. Dreaming also restructures memory so that it stays high-signal as it evolves, and Anthropic calls this especially useful for long-running work and for multiagent orchestration, the arrangement in which a lead agent delegates pieces of a job to specialist agents.

Harvey provides an example. It uses Managed Agents to coordinate complex legal work such as long-form drafting and document creation. With dreaming, Harvey's agents remember what they learned between sessions, including filetype workarounds and tool-specific patterns. Anthropic's announcement of May 19, 2026 reported that completion rates went up about 6x in Harvey's tests.